**`predefined_agents` holds a pinned version**

`predefined_agents` (`predefinedAgents` in Java and PHP, `PredefinedAgents` in C# and Go) is the list under `subagents` or `workflows` through which one Claude Managed Agents (beta) agent names another. The listing agent keeps the version it pinned, even after the listed agent is updated, until you update the listing agent as well. Deployments behave the same way: each pins an agent version and must be pointed at the new one. A tighter tool set on the updated agent does not reach either place until those pins are moved.